**`idle` with `requires_action` blocks `user.message`**

`idle` with stop reason `requires_action` describes a Claude Managed Agents (beta) session in which no thread is working and a thread is waiting on your client, for example for a tool result or a confirmation. In this state a `user.message` returns 400. Answer the waiting tool calls, then send the message. Sessions with async tools are the exception, since such a session can accept a message while calls are open.